`.or_unset()` makes a `None` disappear from a Claude API request in Anthropic's beta Rust SDK. Call it on an `Option` that you are passing to the setter of a nullable field, meaning a field that accepts `null`. When the `Option` is `None`, the request leaves that field out. The method is available only after this import:

```rust
use anthropic::OptionExt;
```

Its sibling `.or_null()` behaves differently, sending `null` for `None`.